**`getHostContext()` and host theming in MCP app widgets**

`app.getHostContext()` is the `App` class method an MCP app widget uses to learn the host's theme. Anthropic's build-mcp-app skill says to read it after `connect()` and to use `app.onhostcontextchanged` for live updates:

```js
await app.connect();
app.getHostContext()?.theme
```

For styling, the skill advises toggling a `.dark` class on `<html>`, keeping colors in CSS custom properties with a `:root.dark {}` override block, and setting `color-scheme`. It also warns that `mix-blend-mode: multiply` should be disabled in dark mode, because it makes images vanish.